The `App` class from `@modelcontextprotocol/ext-apps` is inlined at build time in every widget template of the `build-mcp-app` skill, part of the `mcp-server-dev` plugin in anthropics/claude-plugins-official. The templates do not load it from a CDN. An MCP app widget runs in an iframe, and the iframe's Content Security Policy (CSP) blocks script imports from CDNs, so the library code has to be embedded in the widget's own HTML.